**Worked example: a meeting and a follow-up task with Titan Email**

A user has added Titan Email, a plugin from the Claude marketplace. Its integration, Titan MCP, connects Claude to the user's Titan business email account and opens email, calendar, tasks and contacts to Claude. The user wants to book a meeting with a colleague and keep a reminder to prepare for it. This example matches each part of the job to the plugin's listed tools.

**Settings first.** Claude's connector settings let the user give every tool one of three levels: Always allow, Needs approval, or Blocked. This user chooses Needs approval for `insertEvent`, because the plugin's listing warns that creating events notifies other people and should be reviewed before approval.

**Finding the colleague.** The contacts tool is `lookupContacts`.

**Finding a time.** Checking availability draws on the calendar tools `getCalendarList` and `getBusySlots`. The plugin also lists `getCurrentTime`.

**Booking.** The third calendar tool, `insertEvent`, corresponds to creating a calendar event with invites. The user reviews the event and then approves it.

**Adding the reminder.** Four tools deal with tasks: `createTask`, `completeTask`, `getTaskList` and `getCompletedTasks`. The preparation reminder is a job for `createTask`.

**Closing it out.** After preparing, the user asks Claude to mark the task as done, which corresponds to `completeTask`. The two remaining task tools, `getTaskList` and `getCompletedTasks`, are the ones for reading tasks afterwards.